**Added `profile` to our Claude sign-in request so we could greet people by name, and now login breaks. Staging shows an error page, while the service that uses pushed requests gets `invalid_scope`. Same bug?**

Most likely, yes: both symptoms match a scope that isn't allowed for your app. Signing in with Claude, a Beta Service, reports this problem differently depending on where the request goes:

| Request | Result |
| --- | --- |
| Standard authorization request | Error page with no redirect |
| Pushed authorization request (PAR) endpoint | `invalid_scope` |
| Token endpoint | `invalid_scope` |

You have two fixes. Turn the scope on from the app's **Permissions** tab, or stop requesting it. Since you want the `name` claim, which needs `profile`, turn it on. The error page also appears for a missing or invalid parameter, so check those if it persists.